To have Claude take over the screen rather than work in the background, a user on macOS 15 or later changes one option in Claude Desktop. The place to look is Settings > Capabilities, in the Computer use section; the fallback location is Settings > System, under This computer. There the user picks "Full control" for "How Claude uses the apps you allow." The option governs computer use, the beta feature for Pro, Max, and Ultra plans through which Claude clicks and types in apps in Claude Cowork and Claude Code.